`Authorization: Bearer $ANTHROPIC_COMPLIANCE_API_KEY` is the header that authenticates Anthropic's example request for Delete file, the Claude API's Compliance API endpoint that permanently deletes a file. The example leaves out the optional `x-api-key` header and sets `anthropic-version` to `2026-10-21`:

```bash
curl https://api.anthropic.com/v1/compliance/apps/chats/files/$CLAUDE_FILE_ID \
    -X DELETE \
    -H 'anthropic-version: 2026-10-21' \
    -H "Authorization: Bearer $ANTHROPIC_COMPLIANCE_API_KEY"
```